`generateJWT(apiKey, apiSecret)` is the Node example function in the Scribe skill of the partner-built Zoom plugin (anthropics/knowledge-work-plugins). It uses the `jsrsasign` library to produce the JSON Web Token that authenticates requests to the Zoom Scribe API. The API key becomes the `iss` claim, and the API secret signs the token.

```js
import { KJUR } from 'jsrsasign';

export function generateJWT(apiKey, apiSecret) {
  const iat = Math.round(Date.now() / 1000) - 30;
  const exp = iat + 60 * 60;
  return KJUR.jws.JWS.sign(
    'HS256',
    JSON.stringify({ alg: 'HS256', typ: 'JWT' }),
    JSON.stringify({ iss: apiKey, iat, exp }),
    apiSecret,
  );
}
```

Here `iat` is the current Unix time in seconds minus 30, and `exp` falls one hour after `iat`.